**Getting a 400 from `project_ids[]` on the Compliance API remote sessions list. What are the rules?**

The `project_ids[]` filter on `GET /v1/compliance/apps/sessions/remote` limits the list of remote sessions (Cowork sessions in Anthropic-managed cloud environments) to those of particular projects, and it comes with several conditions:

- It takes up to 10 project IDs.
- It requires exactly one organization.
- It cannot be combined with `user_ids[]`.
- It accepts only the ID of a project whose `is_coordinated` is true; the ID of any other project returns 400.
- It also returns 400 when the projects you named hold more than 5,000 sessions between them.

For your error, check `is_coordinated` on every project in the request, then consider the combined session count.